Redoing an earlier session's work by going back through every separate piece of data is the problem that searchable memory is meant to avoid. In the Claude marketplace, the Meko plugin addresses it in two steps, as its listing describes them: AI conversations are saved, and facts are then extracted from them into memory. A later session can search that memory instead of reprocessing the raw material.